**Two teammates disagree. One says Claude on Google Cloud gets Access Transparency, and the other says it doesn't. Who's right?**

Each is right about a different offering, since coverage follows whoever operates the platform. Claude Models on Google Cloud (Anthropic managed) is covered: human access to your content by Anthropic personnel produces `anthropic_access` events within the Compliance API, and you read them with Google Cloud credentials. Claude Models on Google Cloud (Google managed) is a partner-operated platform and is not covered, so customers there should refer to that platform's own transparency controls. Check which of the two your project uses. On the Anthropic-managed offering, events depend on Access Transparency being enabled for your organization or workspace.